When a member of a Claude Team or Enterprise organization finds that a kind of artifact isn't available, or that an artifact can't be shared with someone outside the organization, the cause may be an organization-level choice. Artifacts are the documents, decks and similar work Claude keeps on their own pages. On these plans, both the permitted kinds and outside sharing are decided by an owner of the organization.